**Q: tfcompat gave me exit code 1 on my change to the Anthropic Terraform provider. That has to mean I introduced a breaking change, doesn't it?**

Not necessarily. For tfcompat, the breaking-change check in anthropics/terraform-provider-anthropic, exit code 1 covers two cases: the tool found a breaking change, or it found a path it could not test. Your change may have hit either one. The other two codes each have a single meaning. Exit code 0 says the change is compatible, and exit code 2 says the tool could not run. A breaking change here is the head build of the provider rejecting, replacing, or changing something that the base build did not.